Public company profiles, a user's own tracked competitors, and market history become available by connecting LMTY, according to a Claude marketplace plugin listing. Its wording is "Connect LMTY for public company profiles, your tracked competitors, and market history." The plugin that this instruction belongs to is LMTY Skills, which offers AI skills for company and market research.